A genealogy service sends Claude hundreds of transcribed letters and asks for a family narrative. On Claude Opus 4.1, jobs that were too big failed with a 400 error, and the Python code caught it. After the move to Claude Opus 5.6, the same jobs succeed, but a few narratives end mid-sentence and get mailed out anyway.

The two models treat the context window limit differently. Without the `model-context-window-exceeded-2025-08-26` beta header, Claude Opus 4.1 returns a 400 error when input plus `max_tokens` exceeds the window. Claude Opus 5.6 accepts the request as long as the input fits, and a response that fills the window stops with the stop reason `model_context_window_exceeded`.

The service should check for it before mailing anything:

```python
response = client.messages.create(...)

if response.stop_reason == "model_context_window_exceeded":
    # Handle context window limit appropriately
    pass
```